A school librarian fields questions about AI that have little to do with cheating. One student wants a say in how it is used, another has no device at home, and the ecology club asks about electricity. The ethics lesson of the Claude Academy course AI Fluency for K-12 Educators frames all three as ethical tensions. Student agency asks who controls how AI is used: the student, the educator or the system. Equity of access asks who benefits from AI and who may be excluded due to access or resources. Environmental impact asks how the energy use, compute demand or scale of AI systems factors into ethical decisions. The librarian can select one or two of these and note why they matter for the students he serves.